**Configuring Grafana notifications through the provisioning API**

To suppress notifications during set time windows, Grafana offers `GET/POST /api/v1/provisioning/mute-timings`. To create or update one message template, a caller sends `PUT /api/v1/provisioning/templates/{name}`, and `GET /api/v1/provisioning/templates` lists the existing ones. A `slack`, `email`, `pagerduty` or `webhook` destination, among other types, is a contact point with `uid`, `name`, `type` and `settings`. Contact points are listed and created with `GET/POST /api/v1/provisioning/contact-points`, then updated or deleted with `PUT/DELETE` on `/api/v1/provisioning/contact-points/{uid}`. These routes are documented by the grafana-api skill in Anthropic's `grafana` plugin.